**What does `sdk_host.action_state` mean? I see "return" on one event and "label" on another.**

Its meaning depends on the action. On Claude Code's `claude_code.host.mobile_simulator.action` OpenTelemetry event (v2.1.213 or later), which records actions handled by Claude Desktop's built-in iOS Simulator tools, the attribute is used in two ways.

For `press_key`, `set_appearance`, `set_keyboard` and `rotate` calls, it holds the option that the action named: `"return"` is the key that was pressed, and `"left"` would be a rotation.

For `tap` calls that pick an on-screen element by its text, it says which property of the element the call compared with that text. The value is `"label"` (the default), `"value"` or `"role"`. The text being matched is not part of this event.